**When idle Claude Tag sessions become eligible for deletion**

Claude Tag sessions can be deleted once they have gone a set number of days without activity, under the "Retention policy" admin setting for Claude Tag. Turning Claude Tag off does not suspend this. The day count is not a guarantee of deletion, because some sessions are kept longer. The Claude Compliance API reports the count through `GET /v1/compliance/organizations/{organization_id}/settings`, returning null while the retention setting is off. The integer entry to read is `claude_in_slack_session_retention_days`.